`quickstart-slack-assistant-env` is the environment name used by the claude-quickstarts Slack × Claude Managed Agents bridge. Environment names are unique per workspace, so `ant apply` fails with 409 if it already exists, usually from an earlier run of the quickstart's old `agents/setup.sh`. The environment is created first, so the agent is not created either. `ant apply` can't adopt an existing resource. Either change `name` in `environments/slack-assistant.yaml` and rerun `ant apply agents environments`, or delete that file, set the existing environment's ID as `CLAUDE_ENVIRONMENT_ID` in `.env`, and run `ant apply agents`.